Reviews on one open-source project arrive in every shape: some are a single line, and others bury the verdict in the fifth paragraph. The technical writer who keeps the contributor guide is looking for a fixed layout to borrow.

The `review-pr` slash command in the anthropics/claude-cookbooks repository gives Claude this format for presenting a review:

```
## PR Review

**Recommendation**: APPROVE | REQUEST_CHANGES | COMMENT

### Summary
### Actionable Feedback (N items)
### Detailed Review
#### Code Quality
#### Security
#### Suggestions
#### Positive Notes
```

The Recommendation, one of three values, comes directly under the "PR Review" heading. The Summary is a 1-2 sentence overview of what the PR does, and Actionable Feedback is a checklist. Within the Detailed Review, Code Quality covers patterns, readability and maintainability, Security holds security considerations, Suggestions holds optional improvements, and Positive Notes records what was done well.